**The SlashCommand tool in Claude Code**

The SlashCommand tool was added in Claude Code 1.0.123 on September 23, 2025. It enabled Claude to invoke the user's slash commands, the commands that begin with `/`. The same version also changed how `--debug` output was handled, migrating the debug logging to a file so that it would be easy to tail and filter.